**Someone added a block entry in Claude Tag. What does the feed call it?**

*A colleague told me she set up a block entry on one of our Bundles this morning. What value should I expect in the event?*

Look for `deny`. A Claude Tag domain entry that blocks traffic is called a block entry, but its Activity Feed rule events use `action` set to `deny`. A new entry records `ccr_agent_proxy_rule_created`, and a later edit records `ccr_agent_proxy_rule_updated`, which shows `deny` if the entry is a block entry after that edit. The other two values, `allow` and `require_approval`, belong to allow entries and entries that require approval.

If you find nothing, check that the Compliance API was on when she made the change, because the feed records nothing while it's off. The Claude Tag API is in beta and limited to Claude Enterprise organizations.